**`routes` in the MCP tunnel proxy config**

`routes` tells the MCP tunnel proxy which upstream MCP server handles each subdomain of the tunnel's domain. It lives in `config/mcp-proxy.yaml` in the Docker Compose deployment of MCP tunnels on Claude Platform (research preview). Its shape is a flat map, not a list: each key is a subdomain and each value is an upstream URL.

```yaml
routes:
  echo: http://hello-mcp:9000
```

The `echo` entry points at the optional sample MCP server, which runs as the `hello-mcp` Compose service. Replace that entry with your own routes, or add yours beside it.